Finding people, whether decision-makers for a lead list or candidates for a role, is covered by several tools within one Claude marketplace plugin. Two carry a `_v2` suffix: `crustdata_people_search_db_v2` and `crustdata_people_search_live_v2`. Three others do not: `crustdata_people_search_semantic`, `crustdata_people_search_researchers` and `crustdata_people_search_developers`. All five are people search tools of Crustdata: B2B Contacts, Prospecting & Recruiting.